Two reports run side by side at a mobile-banking app studio: one for what people consume on Claude, one for what automated jobs consume. The developer porting them to newer endpoints can't find the old account parameters.

The beta Usage and Cost Analytics API (`/v1/organizations/analytics/usage` and `/cost`) folds those parameters into the actor, the identity behind a request:

| Legacy Usage and Cost API | Analytics API |
| --- | --- |
| `account_ids[]`, `service_account_ids[]` | `actor_ids[]` |
| `group_by[]=account_id`, `group_by[]=service_account_id` | `group_by[]=actor` or `actor_type` |
| `context_window[]` | `context_windows[]` |

The tagged IDs he already stores go into `actor_ids[]` unchanged. A single query grouped by `actor` now serves both reports: he reads `actor.user_id` for a person and `actor.service_account_id` for a service account. The context window filter is easy to overlook, because only a plural `s` distinguishes the new name.